# Handover memo: what caps our Claude Managed Agents traffic

To the engineer taking over the ticket-triage service,

The service runs on Claude Managed Agents, which is a beta feature on the Claude API, Amazon Bedrock, Claude Platform on AWS, and Claude Models on Google Cloud (Anthropic managed). Here is what bounds how fast it can go.

Our morning backlog is the busiest moment. Each ticket gets a new session, and creating a session is a call to a create endpoint. Create endpoints, the kind that make agents, sessions and environments, are held to 300 requests per minute. A backlog of 900 tickets needs at least three minutes of session creation, and longer if we create agents or environments in the same window.

After a session starts, the dashboard opens a stream on it. Stream requests are classed as reads, together with retrieve and list requests, and reads are held to 1,200 requests per minute. When you add a dashboard widget that lists or retrieves something, add its requests to the same total as the streams.

Neither figure belongs to this service alone. Both are set for the organization, so the analytics team's Managed Agents jobs are measured against the same 300 and the same 1,200. Talk to them before scheduling anything large at 09:00.

Finally, staying under those two numbers clears only the Managed Agents endpoint limits. Our organization-level spend limits and usage-tier rate limits remain in force, so review them whenever ticket volume grows.